**Installing `claude-for-msft-365-install`**

The `claude-for-msft-365-install` plugin, which deploys the Claude for M365 Office add-ins through third-party platforms, is distributed in the financial services marketplace. Two shell commands register that marketplace and install the plugin from it:

```bash
claude plugin marketplace add anthropics/financial-services
claude plugin install claude-for-msft-365-install@claude-for-financial-services
```

The setup wizard is a slash command, so it runs from inside Claude and not in the shell:

```
/claude-for-msft-365-install:setup
```